CMEK on Claude Enterprise (customer-managed encryption keys) doesn't move older search indexes under your key when it takes effect. Content indexed beforehand remains under Anthropic's key until that content is updated or deleted. Updating an existing chat or project file once the key is in effect causes it to be indexed under your key. Revocation has a limit that follows from this: revoking your key doesn't lock the index of content that was indexed earlier and left unchanged.